The head of customer support at a travel agency asks her one engineer, Daniel, for a plain list of what tools each of their Claude Managed Agents has been given. Daniel already manages the agents with the Anthropic Terraform provider, which is in public beta, so he turns to its `anthropic_beta_agents` data source.

That data source returns agents in `items`, and each agent has a `tools` list. An entry of `items.tools` has three nested attributes, all read-only: `agent_toolset_20260401`, `custom` and `mcp_toolset`. A complete list has to cover all three names.

```hcl
data "anthropic_beta_agents" "support" {}

output "tools" {
  value = data.anthropic_beta_agents.support.items[*].tools
}
```

Daniel leaves `max_items` unset, because the data source fetches all items when that argument is unset or 0. He then groups the report under `agent_toolset_20260401`, `custom` and `mcp_toolset`.